The dispatcher in a smart-building agent executes every `tool_use` block that it finds, such as changing a thermostat schedule or unlocking a door. Its plans are long, so the agent continues them over several requests on Claude Sonnet 5.5.

That continuation is Resumable Messages (beta, header `resumption-2026-10-08`), and the dispatcher needs a gate in front of it. Two kinds of response contain tool calls that must never run. The first is a refused response, recognizable by a `stop_reason` of `refusal`. The second is a response with the rare `schema_enforcement_failed`, which the agent also discards rather than adding its `content` to the `assistant` message.

A paused response differs again. While a token is `available`, the agent sends a complete `tool_use` block back without a `tool_result`.